A fitness instructor's app needs two kinds of messages: a "start the timer" signal for the whole class, and a private note to one person who is falling behind. Her developer wants to know whether that takes two different calls. In the C++ example for the Zoom Video SDK for Windows, in the Zoom plugin of Anthropic's knowledge-work-plugins repository, both use the command channel's `sendCommand`, and the first argument decides the audience. Passing a null user sends the command to all participants. Passing a specific `IZoomVideoSDKUser*` sends it only to that participant. The command text is held in a `std::wstring`, and `c_str()` supplies it to the call.

```cpp
// In SendToAll
ZoomVideoSDKErrors err = m_cmdChannel->sendCommand(nullptr, command.c_str());

// In SendToUser
ZoomVideoSDKErrors err = m_cmdChannel->sendCommand(user, command.c_str());
```

Here `m_cmdChannel` is the `IZoomVideoSDKCmdChannel*` that the example's `CommandHandler` class keeps.